**`os.environ[...]` and `os.environ.get(...)` in `WorkloadIdentityCredentials`**

`WorkloadIdentityCredentials` is passed as `credentials` to `anthropic.Anthropic` so that a Python workload on AWS reaches the Claude API through Workload Identity Federation. In this example, three IDs are read with `os.environ[...]` and the workspace ID with `os.environ.get(...)`:

```python
import os

import anthropic
from anthropic import WorkloadIdentityCredentials

client = anthropic.Anthropic(
    credentials=WorkloadIdentityCredentials(
        identity_token_provider=get_sts_web_identity_token,
        federation_rule_id=os.environ["ANTHROPIC_FEDERATION_RULE_ID"],
        organization_id=os.environ["ANTHROPIC_ORGANIZATION_ID"],
        service_account_id=os.environ["ANTHROPIC_SERVICE_ACCOUNT_ID"],
        workspace_id=os.environ.get("ANTHROPIC_WORKSPACE_ID"),
    ),
)
```

`get_sts_web_identity_token` is a function of your own that calls AWS STS and returns the token string.